**Is the connection really idle while Claude reasons?**

*I wrote a small relay between our app and the Claude API. It closes a stream if no words come through for a while, and long thinking keeps tripping it.*

No, there is traffic on the wire. During thinking, the API holds the stream open by sending events with no text in them, for example `thinking_delta` events whose `thinking` string is empty. Your relay overlooks that activity because it counts only text.

You have two ways to fix it. Change the relay so that every event restarts the timer, whether or not it contains text, or give it a longer timeout. The same advice applies to any client or proxy in the path that times out while waiting for text.